Streaming one turn and not the next, switching service tier, or attaching different request metadata will not disturb thinking blocks replayed to the Claude API. Nor will shuffling cache markers around the request or deleting them. When hunting for the edit that failed the preserved-thinking prefix check, a developer can set aside differences in `stream`, `service_tier` and `metadata`, which are not in the compared prefix today, along with any change to `cache_control` placement.